**Headers accepted by Create Tunnel**

Create Tunnel (`POST /v1/tunnels`), the Claude API endpoint that creates an MCP (Model Context Protocol) tunnel, accepts three Anthropic headers: `anthropic-version`, `anthropic-beta` and `anthropic-workspace-id`. The `anthropic-beta` header must carry `mcp-tunnels-2026-06-22`, since the Tunnels API requires it. The `anthropic-workspace-id` header is optional. The Tunnels API is in research preview and may change without a deprecation period.

```
anthropic-version: 2026-10-21
anthropic-beta: mcp-tunnels-2026-06-22
```